The same document can total one number of tokens on one Claude model and another number on a different model, because models differ in how they split text into tokens. An app that summarizes a PDF should measure it with the very model that will write the summary. In practice, the `model` value passed to the Claude API's token counting call, `client.messages.count_tokens()`, should match the one passed to `client.messages.create()`, as the count holds only for the model it names.